# Glossary of Eve Legal Terms

Eve Legal runs an AI-native platform for plaintiff-side law firms on the Claude Platform. The four terms below appear in Anthropic's customer case study of the company.

**AI outcomes team.** A dedicated group at Eve that works with each new law firm during its first 90 days. The case study reports that this guided period automates 80% of the work the firm previously did by hand.

**PlaintiffBench.** Eve's proprietary benchmark for evaluating model candidates. It consists of around 420 test suites, and every model the company uses is run against it. Matt Noe, Co-founder and Chief Product Officer, said Eve is "only willing to move forward on a model when we have confidence in those benchmarks."

**Style adherence.** The quality of a draft sounding as though the law firm wrote it, which Eve's drafts must have. To that end, firms give Eve their document templates. Noe said Eve found that Claude models, Opus in particular, deliver it, and he called the output "very personalized to the lawyer's style of writing." Claude Opus 4.8 was the production default for Eve's most complex work when he spoke.

**Wall-E.** Eve's internal, Claude-powered developer productivity system, and one part of the company's practice of building Claude Code into every engineering workflow. Its trigger is a support ticket or production incident landing in Slack. Wall-E responds by creating an isolated environment in which Claude agent loops debug the problem and open a merge request. According to the case study, triage that took three to four hours fell to minutes.